The portfolio-rebalance-review skill (Claude for Financial Advisors) warns that the platform's performance comparison tool silently narrows to the window that both portfolios cover. When a recently added holding makes that shared window short, Claude is told to say so and to say how short, because an eight-month comparison presented as a multi-year one is worse than no comparison at all. Claude quotes what the platform returns instead of recomputing it, and states the advisory fee that the platform applied.